Before rolling out a new data integration to the finance team, Olu, an IT administrator at a publishing house, wants to write a short internal guide. He needs an exact inventory of what the integration gives Claude to work with.

The integration is the Sigma connector for Claude, which lets users query, search, and explore their data in Sigma from the Claude interface. Its Claude marketplace listing names ten tools:

```
begin_session
describe
list_documents
query
search
screenshot
list_resources
read_resource
call_agent
build_workbook
```

Olu can copy these names into his guide as written. Several of them echo abilities the listing describes in prose: querying data, searching across the organization for relevant data, calling a Sigma agent to kick off agentic workflows, and building a Sigma workbook that saves an analysis in a shareable dashboard.